**"An entry would raise read-only access that the bundle grants"**

Seeing this phrase in a Claude Tag API response tells you that a Bundle update tried to add, through the write access list `repositories` alone, an entry covering a repository the Bundle holds as read-only. If the upgrade was intended, resend with `read_only_repositories` alongside `repositories`. If it wasn't, look in `error.details.repositories` and drop those entries, which leaves the read-only access untouched. The error code behind the message is `repository_read_only`, with HTTP status `400`. The API is a beta available to Claude Enterprise organizations only.